**Restricting Claude usage data to particular API keys or workspaces**

*I only care about two keys and two workspaces. How do I pass them, and where do I even find the IDs?*

On the legacy Usage and Cost API's `/v1/organizations/usage_report/messages` endpoint, for Claude Console organizations, use `api_key_ids[]` and `workspace_ids[]`. Write the parameter once for every ID:

```bash
curl "https://api.anthropic.com/v1/organizations/usage_report/messages?\
starting_at=2025-01-01T00:00:00Z&\
ending_at=2025-01-08T00:00:00Z&\
api_key_ids[]=apikey_01Rj2N8SVvo6BePZj99NhmiT&\
api_key_ids[]=apikey_01ABC123DEF456GHI789JKL&\
workspace_ids[]=wrkspc_01JwQvzr7rXLA5AGx3HKfFUJ&\
workspace_ids[]=wrkspc_01XYZ789ABC123DEF456MNO&\
bucket_width=1d" \
  -H "anthropic-version: 2026-10-21" \
  -H "x-api-key: $ANTHROPIC_ADMIN_KEY"
```

The List API Keys endpoint returns your organization's API key IDs, which look like `apikey_...`. Workspace IDs look like `wrkspc_...` and are available from the List Workspaces endpoint or from the Claude Console.